Beatriz handles IT support at a design studio. Several developers report that fast mode in Claude Code won't turn on at their desks. She traces it to the studio's web proxy, which doesn't turn requests away but catches them and sends back a page of its own.

Claude Code runs a client-side availability check for fast mode, and her proxy is intercepting that check's request. `CLAUDE_CODE_SKIP_FAST_MODE_ORG_CHECK` is meant for proxies that intercept the request rather than refuse it: setting it to `1` skips the check. She adds it to each developer's `~/.claude/settings.json`:

```json
{
  "env": {
    "CLAUDE_CODE_SKIP_FAST_MODE_ORG_CHECK": "1"
  }
}
```

A network that blocks the check's direct request to `api.anthropic.com` calls for `CLAUDE_CODE_SKIP_FAST_MODE_NETWORK_ERRORS` instead, which treats a failed check as available.